"Get help" is the menu item that opens Anthropic's support messenger for Claude, and for the Claude API or Console. After logging in to the Claude or Console account, click your initials or name in the lower left corner and select "Get help." Click "Send us a message" to start chatting with Fin, the AI support bot, then click "Accept," choose your issue from the options and add details when prompted. Logged-in users can also open the messenger with the icon in the lower right corner of any Help Center page.